**Support bot gets details wrong. Just max out effort?**

*It answers one ticket at a time on Claude Managed Agents. I figured the top effort setting would fix things.*

Effort is one of three levers, and the top isn't automatically right. For an agent in Claude Managed Agents (beta) that answers questions one at a time, improve accuracy this way:

1. Give it the documents and tools it needs.
2. Tell it in its `system` prompt to check its own work before it replies.
3. Raise effort above the model's default, set on the agent's model as `model: {"id": ..., "effort": ...}`.

On Claude Fable 5.2 and Claude Mythos 5.2, go above `high` only where you have measured a gain. Extra checker agents or a second model call are the route to avoid, since each pass multiplies the cost of every answer.